To link two containers, a developer on a bakery's wholesale-ordering app would normally point one at the other's service name. The stack that exposes her private tools to Claude uses `localhost` instead, and she is tempted to "fix" it.

The line is intended. The quickstart for MCP tunnels on Claude Platform, a research preview with access on request, runs a two-container tunnel stack: a proxy and cloudflared. The proxy listens on port 8080, as set in `config/mcp-proxy.yaml`:

```yaml
listen_addr: ":8080"
```

In `docker-compose.yaml`, the `cloudflared` service targets that same port and is attached to the proxy's network:

```yaml
command: tunnel --no-autoupdate run --url http://localhost:8080
network_mode: "service:mcp-proxy"
```

The `network_mode` setting is what places cloudflared on the `mcp-proxy` service's network, so `http://localhost:8080` refers to the proxy's listener. She keeps all three lines as written.